**Interpreting OAuth sign-ins in the Claude Tag Activity Feed**

When the Activity Feed shows one Claude Tag credential created and another deleted, the cause may be a sign-in for an `mcp_oauth` credential, which is recorded that way. A `ccr_agent_proxy_credential_rotated` event that lacks a Bundle ID, for a credential whose `id` stayed the same, is what the feed records when an `oauth2_authorization_code` credential is signed in or renewed automatically. Recording depends on the Compliance API being on, and the Claude Tag API itself is a Claude Enterprise-only beta.